**Q: I avoid `/fork` in Claude Code because the forked session edits the same checkout as the original. Any way around that?**

No workaround is needed on current versions, because that behavior was replaced. Claude Code 2.1.221, released August 4, 2026, changed sessions forked with `/fork` to create a new worktree of their own. A worktree is a separate git working directory, so the fork no longer works in the original session's checkout. What you remember was true before 2.1.221. One practical consequence is that you should look for a forked session's file changes in its new worktree, not in the checkout where you started the original session.